`client.messages.create` needs no beta header to work with a Claude Files API document. The user message's `content` array pairs a text block holding the question with a `document` block holding the `file_id`, and the answer is printed from the text blocks of `response.content`. In this TypeScript example, `uploaded` comes from an earlier `client.files.upload` call.

```typescript
const response = await client.messages.create({
  model: "claude-opus-5-6",
  max_tokens: 16000,
  messages: [
    {
      role: "user",
      content: [
        { type: "text", text: "List the risks named in this report." },
        {
          type: "document",
          source: { type: "file", file_id: uploaded.id },
        },
      ],
    },
  ],
});

for (const block of response.content) {
  if (block.type === "text") console.log(block.text);
}
```